**Telling a session's IAM role apart from the sandbox's role**

Two roles are easy to confuse in Managed Agents (beta) on Amazon Bedrock. One is the execution role of the sandbox that `environment_id` names. The other is the IAM role the session itself runs as, fixed at creation and unchanged for the life of the session. The session object reports that second role as an `aws_role` object with a `role_arn`, in the field `execution_identity`:

```json
"execution_identity": {
  "role_arn": "arn:aws:iam::111122223333:role/ExampleRole",
  "type": "aws_role"
}
```